A volunteer building a food bank's site wants three information cards side by side on large screens and stacked on small ones. He would rather not write width-specific style rules himself.

Anthropic's October 10, 2025 article "Build responsive web layouts" describes how CSS frameworks such as Bootstrap and Tailwind handle this. They provide responsive class systems that abstract away media query logic, the CSS rules that change styles by screen width. Developers add classes like `col-md-6` or `lg:flex-row`, which automatically apply styles at predefined breakpoints. The article shows a card grid built this way:

```html
<div class="grid grid-cols-1 lg:grid-cols-3 gap-4">
  <div class="card">...</div>
  <div class="card">...</div>
  <div class="card">...</div>
</div>
```

The responsive behavior is set by the class names on the outer `div`, and the volunteer writes no `@media` rule of his own.